The logs of an accessibility-fixing agent for websites show something odd. Claude Sonnet 5.5 completes the requested change, then keeps going, checking its finished work round after round. The developer had recently raised the effort parameter, which governs how much thinking, tool calling, and self-verification the model does, to `max`, and is now thinking about killing runs with a timer.

This is known behavior. At `xhigh` and `max` effort, Claude Sonnet 5.5 can start its own rounds of review after it finishes a task, and those rounds take more time and tokens.

The fix is a prompt change. Anthropic's Prompting Claude Sonnet 5.5 guide has a prompt under the heading "Thoroughness at `xhigh` and `max` effort". Adding that prompt to the agent's system prompt keeps the extra work on the task itself.